**How to poll for a token in Zoom's Device Authorization Flow**

In Zoom's Device Authorization Flow, a browserless device obtains a `device_code` and then repeatedly asks Zoom for tokens while the user authorizes on a phone or computer. These steps follow the OAuth flows guide in the partner-built Zoom plugin.

1. **Convert the interval.** Zoom's `/devicecode` endpoint returns an `interval`, usually 5, and the device must respect it. The value is in seconds, so multiply it by 1000 to get milliseconds.
2. **Send the request.** POST to `https://zoom.us/oauth/token` with `grant_type=urn:ietf:params:oauth:grant-type:device_code` and the `device_code`. Set the content type to `application/x-www-form-urlencoded`, and add an `Authorization: Basic` header holding base64-encoded `CLIENT_ID:CLIENT_SECRET`.
3. **Read the error code.** The plugin's example takes it from `error.response?.data?.error`.
4. **Keep going on `authorization_pending`.** The user hasn't authorized yet, so schedule another poll at the current interval with `setTimeout`.
5. **Back off on `slow_down`.** Add 5 seconds to the interval and continue polling.

The plugin's `pollForToken(device_code, interval)` function sets up its timing like this:

```javascript
const pollInterval = interval * 1000; // Convert to milliseconds
let currentInterval = pollInterval;
```

Inside it, an async function named `poll` sends the request and resolves a promise with `response.data` on success. Its catch block handles failures:

```javascript
const errorCode = error.response?.data?.error;

if (errorCode === 'authorization_pending') {
  setTimeout(poll, currentInterval);
} else if (errorCode === 'slow_down') {
  currentInterval += 5000;
  setTimeout(poll, currentInterval);
} else if (errorCode === 'expired_token') {
  reject(new Error('Device code expired. Please restart authorization.'));
} else {
  reject(error);
}
```